A list of data problems should hold only problems, so mismatches between a plant's exports are sorted by class first and numbered afterwards. Six classes enter the numbered Data problems table and are counted: orphan (1), format drift (2), leading zeros (3), revision suffix (4), case and whitespace (5) and duplicate key (8). A date window mismatch, class 7, receives no row number and is reported on the freshness banner's coverage line. This routing is an instruction to Claude in `morning-plant-pulse`, the overnight reporting skill of Anthropic's Claude for Manufacturing plugin.